# Four groups of Claude Cookbook recipes, by date

Some recipes in the Claude Cookbook (platform.claude.com/cookbook) share a month and a theme. Four such groups are listed here.

**December 2024: multi-LLM workflows.** These arrange several language model calls into a pattern.
- "Basic workflows" offers three simple patterns that give up some cost or latency in exchange for improved performance.
- "Evaluator optimizer" forms a feedback loop from a generating LLM and an evaluating LLM.

**February 2025: extended thinking.** This is Claude's feature for transparent step-by-step reasoning.
- "Extended thinking" introduces it along with budget management.
- "Extended thinking with tool use" pairs it with tools for multi-step workflows.

**September 2025: Claude Agent SDK agents.**
- "The one-liner research agent" does autonomous research using the Claude Code SDK with WebSearch.
- "The chief of staff agent" builds multi-agent systems from subagents, hooks, output styles, and plan mode.
- "The observability agent" reaches external systems via MCP (Model Context Protocol) servers, for GitHub monitoring and CI workflows.

**October 2025: Skills.** Skills extend Claude with specialized capabilities.
- "Introduction to Claude Skills" applies the Excel, PowerPoint, and PDF skills to document creation, data analysis, and workflow automation.
- "Claude Skills for financial applications" turns those skills to dashboards and portfolio analytics.
- "Building custom Skills for Claude" shows how to create, deploy, and manage your own skills for specialized organizational workflows.

A person who wants to learn about hooks or plan mode should open the chief of staff recipe, and one who wants a slide deck generated should start with the Skills introduction.